**Sending one gateway configuration to every developer machine**

An administrator who wants all Claude Code users routed through the company's LLM gateway, without asking each person to set variables, can deliver the configuration centrally. MDM, registry policy, and configuration management are the delivery channels, and what they deliver is a managed settings file. The gateway address goes in the file's `env` block as `ANTHROPIC_BASE_URL`, and any conditional variables that the gateway setup calls for are added next to it.

```json
{
  "env": {
    "ANTHROPIC_BASE_URL": "https://llm-gateway.example.com"
  },
  "apiKeyHelper": "/usr/local/bin/get-gateway-key"
}
```

Here `apiKeyHelper` names the command that Claude Code runs to obtain the gateway credential.